Tomasz rolled out Claude Desktop to developers as a coding tool only, and used configuration keys to keep Chat and Cowork switched off. Reviewing his third-party (3P) deployment in December 2026, he wanted to be sure the setup would hold.

It needed attention. Claude Desktop v18.57950.1 (2026-12-08) deprecated `coworkTabEnabled`, `chatTabEnabled` and `chatAdvancedFileAnalysisEnabled`, and announced that the app stops reading them at 12:00 PM PT on December 17, 2026. Where those keys keep both Chat and Cowork off, both turn on at that time, or when the settings are removed, unless `desktopHome` is `off`. Deleting the old keys early would therefore turn both on as well. To keep them off, Tomasz had to set `desktopHome` to `off` before the deadline and before removing the deprecated keys.